Code that wants to inspect a header before any of the body is read has a specific tool in the Anthropic Python SDK. One access style holds off until a method such as `.text()` or `.iter_bytes()` is called, and that style is `.with_streaming_response`. The other style has the full body read as part of making the request, unless the method streams its result (as with `stream=True`), and that one is `.with_raw_response`.